**Blanking a tenant allowlist is not the same as removing it**

Clearing the allowlist value on a proxy while still sending the header does not lift a Claude for Government tenant restriction. Requests with that empty value fail with HTTP 400 and the error code `tenant_restriction_header_invalid`. Unrestricted treatment applies when the header is missing entirely from the request. The header in question is `Anthropic-Allowed-Tenant-Ids`, which an agency's network appliance injects to name the tenants reachable from its network.